A learning and development lead hears employees ask what an AI push means for their careers, and she wants an example of a leader describing an obligation to staff. Wain Kellum, CEO of Canto, stated one in Anthropic's "Voice of the CEO" interview about the digital asset management company's use of Claude. He described two continuing aims. Canto wants its AI-assisted areas to keep getting better and more autonomous, and it wants to keep teaching everyone at Canto to be a better builder "so they can future-proof themselves and thrive in what comes next." His reason was a personal belief about what the company owes its workforce: "I believe we owe it to our people to prepare them to thrive in this new era of how work gets done." Kellum had earlier said that team members at every level of Canto became builders.